The `managed-agents-2026-04-01` beta header is a requirement for agent configurations in Claude Managed Agents. An agent configuration is a reusable, versioned definition that bundles the model, system prompt, tools, MCP servers and skills that shape Claude's behavior during a session. The feature is in beta on every model, and this is the one header listed as required for it. The exact value is:

```
managed-agents-2026-04-01
```